**Q: My Swift app already talks to Apple's on-device model through the Foundation Models framework. If I want Claude too, do I need a whole separate API layer? And would Claude run on the phone?**

No separate layer is needed. A Swift package, released in beta on June 9, 2026, adds Claude as a `LanguageModel` in Apple's Foundation Models framework. Your app calls Claude through the same `LanguageModelSession` API that it uses for Apple's on-device model.

Claude doesn't run on the phone. The package adds it as a server-side model, so the API is shared while the model runs remotely. The supported platforms are iOS 27, macOS 27, visionOS 27 and watchOS 27 (beta).